**Recording where a calculated ASM value came from**

To declare that "DIN 5.8 was calculated from the sample at `TEST_ID_145`," an Allotrope Simple Model (ASM) record gives `calculated-data-name` as "DIN", a `calculated-result` of value 5.8 with unit `(unitless)`, and its own `calculated-data-identifier`, `TEST_ID_147`. Next to those it adds a pointer to its input:

```json
"data-source-aggregate-document": {
    "data-source-document": [{
        "data-source-identifier": "TEST_ID_145",
        "data-source-feature": "sample"
    }]
}
```

Every calculated value must carry such a link, according to the field classification guide in the Bio-Research plugin's instrument-data-to-allotrope skill. The structure that holds it is the `data-source-aggregate-document`.